**Counting tokens from C# on Vertex AI**

To count tokens from a C# application that reaches Claude through Vertex AI, check which release of the Vertex package the project uses. The Vertex AI client in the Anthropic C# SDK gained token counting on 2026-12-18, and the release that brought it was Anthropic.Vertex 1.1.0.